Two wordings of a Claude agent's instructions are under comparison at a crossword-publishing startup. For each trial run, the developer has to state exactly which revision of the agent is doing the work.

In Claude Managed Agents, a run is a session, and a session can reference a specific version of an agent. The PHP SDK accepts this as an array in the `agent:` argument of `$client->beta->sessions->create()`, with the type, the ID and the version:

```php
$session = $client->beta->sessions->create(
    agent: ['type' => 'agent', 'id' => $agent->id, 'version' => $agent->version],
    environmentID: $environment->id,
    asyncTools: ['type' => 'enabled'],
    title: 'Clue check trial',
);
```

Both values come from an agent that already exists, so order matters: `$client->beta->agents->create()` has to run before the session is created. `$environment` is likewise an environment created earlier.